After seeing how a hosting contract changed over time, a junior counsel wants two more things: a check of the current terms against her team's standard positions, and a new amendment to fix the gaps. The amendment-history skill in the commercial-legal plugin (Anthropic's claude-for-legal repository) does neither, because it is purely historical. It does not draft new amendments. It also does not compare the contract against the playbook, the team's recorded positions kept in `~/.claude/plugins/config/claude-for-legal/commercial-legal/CLAUDE.md`. That comparison is the job of a different skill, vendor-agreement-review. After its output, the amendment-history skill tells Claude to offer follow-ups, one of which is "Want a full playbook review of the current agreement as amended?" That option routes to vendor-agreement-review, where the junior counsel can get the playbook check.